An office manager at a small landscaping company keeps a written inventory of the add-ons her coworkers ask about. One of them has mentioned a tax plugin, and she wants to record exactly what it contains.

For the Intuit TurboTax plugin, the Claude marketplace listing answers this under its "Tools" heading, which names three tools:

```
tax_filing_options
tax_estimate
expert_search
```

She copies those three identifiers into her inventory as written. For a description to go beside them, she can use what the listing says about the plugin as a whole: it offers fast federal tax estimates, helps users discover filing options, and lets them connect with tax pros when they are ready for expert help. The listing describes the tools as Intuit TurboTax-powered.